**Procedures that Claude reads, follows, and sometimes executes**

A request such as producing the daily status report from a fixed template describes a procedure, a set of steps for Claude to read and carry out. Certain procedures include scripts packaged together with the instructions, and in those cases Claude may be the one that runs them. The Claude Platform feature that holds this kind of playbook is a Skill. It differs from a tool, where Claude makes a call and something else runs.